**Artifact tool changes in Claude Code 2.1.275**

The Artifact tool in Claude Code changed in several ways in version 2.1.275 (September 17, 2026). On a first publish it asked for a one-word tab icon, replacing the emoji favicon. Its guidance was improved so that Claude updates a shared artifact in place when the user was given edit access, instead of publishing a separate copy. Its publish and read results also began saying who can open the page and what the owner's Share menu offers.